**I'm new to this. Our plugin lives in our team's own marketplace, and most people haven't set that marketplace up in Claude Code. Do they need to add it by hand before my VS Code install link will work?**

They don't need to add it in advance. When someone opens an `install-plugin` link for the Claude Code VS Code extension and the plugin's marketplace isn't configured in their Claude Code yet, the plugins dialog first asks them to add that marketplace. The plugin installs only once they pick a scope.

For this to work, your link must carry the marketplace's source in the `marketplace` parameter, not its name:

```text
vscode://anthropic.claude-code/install-plugin?plugin=my-plugin&marketplace=owner/repo
```

Replace `my-plugin` and `owner/repo` with your own values.